Before she signs off a build, Fatima, a QA analyst for a ticketing app, has a few minutes to confirm that in-app support basically works. She needs a small set of tests rather than a full regression run.

Three quick probes are listed in the Contact Center iOS 5-Minute Preflight Runbook, part of the partner-built Zoom plugin in anthropics/knowledge-work-plugins. For a Zoom Contact Center iOS integration they are:

- The engagement context/status APIs return valid values.
- The start/end flow works once end-to-end for the target channel.
- Listener callbacks fire on switch and end events without stale state.

Listeners are the app code that receives SDK events. Fatima has a developer read back the engagement context and status, runs one session from start to end on the channel the app uses, and watches the callbacks during a switch and an end. A failure sends her to the runbook's next step, the fast decision tree.